**Q: Our host only allows a short shutdown window. Should I still enable `--defer-shutdown-max-min` on Claude Code self-hosted runners and take whatever time it gets?**

No. Leave the flag unset unless the host's stop timeout, its wait between `SIGTERM` and killing the runner, can cover the full sum: the `n` deferral minutes, the post-release grace and the drain, or `n` minutes plus 155 seconds at defaults. If the timeout expires before the runner finishes, the sessions it still holds miss their `post-session` lifecycle hook.

With `--defer-shutdown-max-min` unset, the runner drains (gracefully shuts down its sessions) on the first signal, which takes up to 80 seconds at default settings. The flag is available in Claude Code v2.1.238 or later, and self-hosted environments are in public beta on Team and Enterprise plans.